Copying data from the closest existing breakout is the fastest way to fill the `data/` directory of a new breakout, an agent scenario in Anthropic's agent-sdk-workshop repository. When customer-support is the nearest match and the new breakout is named `my-agent`, the command is:

```bash
cp 02-breakouts/customer-support/data/*.json 02-breakouts/my-agent/data/
```

The copied JSON files are a starting point. The author then edits their content to fit the new scenario.